Record ownership checks in `single_loop/`, a router that refuses calls it did not declare, a write gate needed for a subagent's write, task id checks in the eval runner, and a signed-in customer named in each task are later changes to the support-desk example of Anthropic's single agent loop kit (anthropics/single-agent-loop-kit). The README places them after the example's two runs on a real model and says that they were checked offline only.